**Design Note: Traceable Data in Claude for Financial Services**

*Problem.* Financial analysis often starts with manual data gathering, in which a professional juggles several browser tabs to collect figures. That process carries a risk of errors.

*Approach.* Claude for Financial Services, a solution that includes Claude Enterprise, connects Claude to the data sources and tools that financial professionals already rely on daily. This makes the multi-tab routine unnecessary and strengthens source verification, which together lower the risk of errors.

*Mechanism.* Model Context Protocol (MCP) connectors link Claude directly to leading financial data providers. Two properties follow for the user. Queries are written in natural language, so a plain question is enough to request data. Responses come back with source citations, which show where the information originated.

*Application to financial modeling.* In the modeling use case, the product generates new models and updates existing ones with real-time data, and it maintains full audit trails while doing so.

*How the pieces relate.*

| Feature | Where it appears |
|---|---|
| Source citations | Responses to natural-language queries made through MCP connectors |
| Full audit trails | Financial models that are generated or updated with real-time data |
| Improved source verification | Work done through connected data sources in place of manual gathering |

*Conditions.* The connectors are available to organizations that have Claude for Financial Services and valid licenses for the providers they want to use. Models and cited answers serve research and analysis, since the product is not built for investment advice.